Leaving out a stopped install makes the certificate audit of a Claude Enterprise MCP tunnel incomplete, and so does treating two installs on the same host or cluster as one. Visit each separately, using its own deployment directory on Docker Compose or its own name and cluster context on Helm. A host that was added to an existing one uses that first host's certificate authority (CA). Don't look for your forward proxy's CA in the results. What you collect from each install, for an Owner to compare with **Certificates**, is its CA fingerprint.